The lead engineer of a logistics team has a bug that touches many files in a large codebase. Pasting one error at a time into a chat window will not cover it, and he wants to know which tool can follow the trail and what he needs before using it.

Claude Code, Anthropic's command line tool for agentic coding, is the one described for this job. According to Anthropic's article "Fix software bugs faster with Claude" (October 28, 2025), Claude Code is built for autonomous debugging across large codebases. It handles multi-file investigations and implements fixes.

The article lists two requirements. The first is installation through npm:

```
npm install -g @anthropic-ai/claude-code
```

The second is access through either the Claude API or a Claude subscription. He needs one of those two in place as well as the installed tool.